**Writing the TLS bypass rule for our Claude Enterprise MCP tunnel client. What destinations, and which sources?**

Destinations: `elm.relay.anthropic.com` and `maple.relay.anthropic.com`. These are the two hostnames that `tunnel-client` connects to, and they are what you exempt from interception on the forward proxy.

Sources: only the tunnel stack's egress addresses, the addresses that its outbound traffic comes from. Limiting the rule this way keeps every other machine on your network covered by inspection and by Tenant Restrictions. A rule that matches any source would drop that coverage for those two hostnames.

If you use Tenant Restrictions, don't add `api.anthropic.com` to the bypass, because it has to stay under interception.